**Passing a parameter into a named workflow (TypeScript Agent SDK)**

A named workflow run by the `Workflow` tool (Agent SDK v0.3.149 or later) may need input, for instance a research question or a list of file paths. The value goes in the `args` field, and the script reads it through a global that is also called `args`. Any JSON value is allowed, even though the published typings show an object map. Send objects and arrays as real JSON rather than stringifying them:

```typescript
const input: WorkflowInput = {
  name: "my-saved-workflow",
  args: { files: ["src/a.ts", "src/b.ts"] },
};
```